An operations director under pressure from a customer asks for the single reason a batch failed so that the team can close the matter today.

The `inspection-to-capa` skill in Claude for Manufacturing does not give one confident verdict. In step 5 it tells Claude to propose ranked candidate causal chains. Each candidate is stated as a chain, and every link carries both the evidence that supports it and the evidence that contradicts it. Each chain also comes with the cheapest test that would confirm or kill it.

The skill's reasoning is that a confident wrong root cause closes the investigation and the fix fails. The director receives an ordered list and a test for each entry. If two candidates are supported equally, both are presented, along with the test that would settle the tie.